`/pre-meeting`, a skill in Anthropic's Claude for Financial Advisors plugin, says that without the advisor's agreement nothing is saved to the portfolio analytics platform and the analytics don't run. That covers an outright no and also a reply that answers the other questions but passes over the save. Claude is told not to ask again in that conversation, including in `/portfolio-rebalance-review`. The prep document is written exactly as when the platform isn't connected, with no "pending", no gap line, no figure computed in place of the analytics and no further reads offered.